Who ends up doing the work separates the options that an agent has in a Claude Managed Agents (beta) session. If other agents do it and the session's agent assigns the tasks and reads their reports directly, those agents are subagents. If a program written by the agent runs many agents in the background and combines their results, that program is a dynamic workflow. If the agent does the work itself and only asks another model for guidance, that model is an advisor, which is unavailable on Amazon Bedrock.